**Q: When I want Claude to revise a draft, is "make it shorter" enough?**

That instruction is fine, but specific feedback works better. Compare it with this: "Cut the first two paragraphs and make the conclusion more action-oriented." The second version tells Claude exactly which part to remove and what the ending should do, whereas "Make it shorter" leaves Claude to decide what goes. Giving feedback at this level of detail is one of the habits of effective Claude users, who review a draft, pick out what isn't working and name it in their next message.